**Q: Claude Data gave me a chart of active customers, and the total looks too high. How can I tell what it counted, and whether the data is stale?**

Open that chart's query. For every chart in Claude Data, Claude writes a query for the data the chart needs and runs it against the data source you connected. The chart shows that query, so you can read exactly what is being counted, and it also shows when its data was last refreshed. Those two details address both of your worries. If the query defines "active" differently from what you had in mind, tell Claude what to change.